`prompt.id` is an attribute on the OpenTelemetry events that Claude Code exports. Its value is a UUID v4, and it links every event produced while a user prompt is processed. Filtering the event stream on a single `prompt.id` value returns the `user_prompt` events, any `api_request` events and any `tool_result` events that occurred during that prompt's processing.